A new engineer notices a message from Claude in a Slack channel that starts with a warning symbol, and he isn't sure whether something broke or whom to tell. The message begins like this:

```
:warning: Heads up
```

That opening marks a Claude Tag spend limit heads-up. The spend limit is the cap on how much of the organization's usage balance Claude Tag can use each month, and Claude posts these notices when usage passes 75% and 90% of it, or of a channel's own limit. The heads-up names the share of the limit used, and it says that an Owner of the Claude organization can raise the limit. If the engineer's team expects more work that month, an Owner is the person to contact.